**Q: I assumed `CLAUDE_CODE_PLUGIN_CACHE_DIR` should point at the plugin cache folder itself. Why did Claude Code put subdirectories inside it?**

The name is misleading. `CLAUDE_CODE_PLUGIN_CACHE_DIR` overrides Claude Code's plugins root directory, which is the parent directory, not the cache. Marketplaces and the plugin cache both live in subdirectories under the path you give. The default root is `~/.claude/plugins`, so choose a directory that plays the same role:

```json
{
  "env": {
    "CLAUDE_CODE_PLUGIN_CACHE_DIR": "/home/you/claude-plugins"
  }
}
```

When you set it under `env` in `settings.json`, write an absolute path. No shell processes those values, so shorthand such as `~` or `$HOME` stays exactly as typed.